**I'm saving the `webhook-timestamp` header as the time a Managed Agents session went idle, but two copies of one event have different values. Which is right?**

Neither marks the occurrence. That header times the delivery attempt, and Anthropic re-stamps it on every attempt. The re-stamping keeps retries from failing the freshness check in the SDK's `client.beta.webhooks.unwrap()`, which rejects payloads more than about five minutes old. For the moment the event happened, read `created_at` at the top level of the payload, shown here without its `data` object:

```json
{
  "type": "event",
  "id": "whe_9d5c1f7e...",
  "created_at": "2026-03-18T14:05:22Z"
}
```

Store `created_at` as the event time, and use `id` to recognize the two copies as one event.